**Q: When I convert a Zoom Video SDK frame to RGB, can I use the same index into the Y, U and V buffers?**

You can't, because in I420 the U and V color planes are half the width and half the height of the Y brightness plane. The Zoom plugin's example for real-time display in anthropics/knowledge-work-plugins, `ConvertYUV420ToRGB(YUVRawDataI420* data, unsigned char* rgbBuffer)`, computes one index for Y and a second index shared by U and V for pixel (x, y):

```cpp
int yIndex = y * width + x;
int uvIndex = (y / 2) * (width / 2) + (x / 2);

int Y = (unsigned char)yBuffer[yIndex];
int U = (unsigned char)uBuffer[uvIndex];
int V = (unsigned char)vBuffer[uvIndex];
```

The buffers are `char*`, so each value is cast to `unsigned char` before use.